On a hobby forum, a graduate student finds a download that promises to make Claude format literature reviews perfectly. The poster is anonymous, and she is about to add it without opening it.

The download is a custom Skill, meaning a folder of instructions, scripts, and resources, made by someone other than Anthropic, that Claude loads for a specialized task. Skills can include executable code, so two precautions apply. Custom Skills should be installed only from trusted sources, and the contents of any custom Skill from an external source should be reviewed before use, to understand what it does.

An anonymous poster gives her no basis for trust, so she can skip this one and create her own Skill by describing her format to Claude in a new chat. Anthropic's built-in Skills, by contrast, are tested and maintained by Anthropic.